**Can the API give me only the failures for a scheduled deployment? Right now I'd be pulling everything and filtering by hand (Python).**

Yes, pass `has_error=True`. In Claude Managed Agents (beta), each trigger attempt leaves a deployment run record, and the Python SDK lists them per deployment:

```python
for run in client.beta.deployment_runs.list(
    deployment_id=deployment.id,
    has_error=True,
):
    print(run.created_at, run.error.type, run.error.message)
```

`run.error.type` and `run.error.message` explain each failure. Drop the filter to see every run. Because successful runs carry a session ID and failed ones carry an error, one expression covers both outcomes:

```python
for run in client.beta.deployment_runs.list(deployment_id=deployment.id):
    print(run.created_at, run.session_id or run.error.type)
```